Claude Models on Google Cloud (Google managed) sits in the same OpenTelemetry group as Amazon Bedrock, Amazon Bedrock (bedrock-runtime) and Microsoft Foundry. In that group, tracing is listed for the Messages API only, on all models. Its sibling offering, Claude Models on Google Cloud (Anthropic managed), falls in the other group, beside the Claude API and Claude Platform on AWS. There, OpenTelemetry (a vendor-neutral tracing standard) is available for Managed Agents as well as for the Messages API.